`CMA_STORE__BACKEND` is the environment form of `store.backend`, which has two values on a self-hosted Claude Managed Agents server. The default, `memory`, holds data that a restart erases. The other, `postgres`, keeps the data in a PostgreSQL database. The remaining `store.*` database settings, `store.database_url` and `store.pool_max_conns` among them, apply only when the backend is `postgres`.

```yaml
store:
  backend: postgres
```